# Worked example: an attendee says "I'm done"

This hypothetical walkthrough shows the opening moves of the submit-solution skill from the GitHub repository anthropics/cwc-workshops. The skill helps attendees of the StockPilot workshop hand in their decomposition of an inventory-management agent.

An attendee finishes editing `agents/starter/agent.py` and types "I'm done". That phrase is one of the skill's intended triggers. Saying "submit" or "open a PR", or asking how to share a solution, would serve equally well.

Claude runs no git commands yet. The skill has it ask three questions first, with AskUserQuestion or simply in conversation. The first concerns the subagent approach chosen for cycle 3 of the workshop, where the listed choices are callable_agents, spawn_subagent, inline or something else. Suppose the attendee picks spawn_subagent. Claude next asks about the hardest part of the workshop, and the attendee says the timing. The third question asks for one thing they would change. Claude keeps all three answers for the body of the pull request.

In the following step, alongside a review of the diff, Claude looks up the final eval score:

```bash
ls -t evals/reports/*/starter.json | head -1 | xargs cat | python -c "import json,sys; d=json.load(sys.stdin); print(f'{d[\"score\"]:.0%}')"
```

Here `ls -t` with `head -1` selects the most recent report matching `evals/reports/*/starter.json`. The Python one-liner loads that JSON and prints its `score` field formatted as a percentage.

With those values in hand, Claude can fill the first two lines under "My decomposition" in the pull request body: spawn_subagent as the subagent approach, and the printed percentage as the final eval score.